**Trading a little accuracy for a smaller research bill**

A startup compiles tables of trade shows from across the web using Claude Fable 5. The bill per table is too high, and editors review every result, so the developer could accept a small drop in accuracy.

Effort, a level chosen for each request on Claude Platform, is one of the levers that exchange cost for intelligence. Anthropic measured it with Claude Fable 5 on four benchmarks: WideSearch, DeepWideSearch, BrowseComp and GDPval. There, `low` effort gave up 1 to 3 points for a third to a half off the cost per task.

WideSearch grades many-row tables from web research, which resembles this product. The developer should run a sample of tables at `low` and at the current setting, then compare accuracy and cost per task. The measured range applies to Claude Fable 5 on those four benchmarks.